# How to Retry a Rate-Limited Zoom API Call

The Zoom Plugin, a partner-built Claude plugin in Anthropic's knowledge-work-plugins repository, documents the signals that Zoom sends about rate limits and a JavaScript pattern for handling them.

1. **Read the standard headers.** Every response carries `X-RateLimit-Category` (Light, Medium, Heavy or Resource-intensive), `X-RateLimit-Type` (`QPS` for per-second, or `Daily-limit`), `X-RateLimit-Limit` (the maximum requests in the current window) and `X-RateLimit-Remaining` (the requests left in it).
2. **Check for code 429.** The per-second error reads "You have reached the maximum per-second rate limit for this API. Try again later." The daily error reads "You have reached the maximum daily rate limit for this API. Refer to the response header for details on when you can make another request."
3. **Find the timing header.** Hitting a per-second or per-minute limit adds `X-RateLimit-Reset`, a Unix timestamp. Hitting a daily limit adds `Retry-After`, an ISO8601 datetime.
4. **Wait and try again.** The function below sleeps until the `Retry-After` date when that header exists. Otherwise it backs off exponentially and adds up to 20% random jitter. After `maxRetries` attempts, 5 by default, it throws `'Max retries exceeded'`.

```javascript
async function callZoomAPI(url, options, maxRetries = 5) {
  for (let attempt = 0; attempt < maxRetries; attempt++) {
    const response = await fetch(url, options);
    
    if (response.status === 429) {
      // Check for Retry-After (daily limit)
      const retryAfter = response.headers.get('Retry-After');
      if (retryAfter) {
        const retryDate = new Date(retryAfter);
        const waitMs = retryDate - Date.now();
        console.log(`Daily limit hit. Retry after: ${retryAfter}`);
        await sleep(waitMs);
        continue;
      }
      
      // Per-second limit - use exponential backoff
      const delay = Math.pow(2, attempt) * 1000;
      const jitter = delay * 0.2 * Math.random();  // 20% jitter
      console.log(`Rate limited. Retrying in ${delay + jitter}ms`);
      await sleep(delay + jitter);
      continue;
    }
    
    return response;
  }
  
  throw new Error('Max retries exceeded');
}
```

The function calls a `sleep` helper that it does not define.